Every request from a Go service that drafts sports match recaps began failing with a 400 error after the team changed the model to Claude Opus 4.8. The request code still sets `BudgetTokens`, left over from an older model.

That field is the cause. It belongs to extended thinking, the mode where the developer fixes a thinking budget with `thinking: {type: "enabled", budget_tokens: N}`. On Claude 4.7 and later models, the Claude API returns a 400 error for `budget_tokens`. The same field is spelled `BudgetTokens` in C# and Go and `budgetTokens` in Java and PHP.

Requests to these models have to move to adaptive thinking, where Claude determines how much to think. In Go, the team sets `Thinking` to `{type: "adaptive"}`, removes `BudgetTokens`, and controls thinking depth through `OutputConfig.Effort`.